Three environments serve a comic publisher's lettering agent, each in its own Kubernetes namespace. Ahead of an upgrade from release 0.16.0, a developer has been matching storage volumes against a spreadsheet by hand to work out which ones belong to sessions that no longer exist.

Self-hosted Claude Managed Agents offers a more direct route. An upgrade from 0.16.0 or earlier can permanently delete the `/workspace` volumes of sessions that were deleted or lost in a restore, and the dispatcher, which manages an environment's sandboxes, logs those sessions. While the old release is still running, this command finds them:

```bash
kubectl -n cma logs deployment/cma-dispatcher --since=6m \
  | grep "could not check the claim's session" | grep "403 Forbidden"
```

The developer runs it three times, once per environment, putting that environment's namespace where `cma` follows `-n`. Each matching line names a session after `session_id`, whose needed files the publisher then copies with its own Kubernetes tools.